A consultancy runs agents for three clients: one on the Claude API, one on Claude Platform on AWS, and one on Google Cloud (Anthropic managed). Ingrid, who owns the reporting script, has three copies of the code that fetches conversation histories and wants to know which parts can be merged.

For List Events, the Claude Managed Agents beta endpoint that returns a session's events, two headers are the same everywhere:

```
anthropic-version: 2026-10-21
anthropic-beta: managed-agents-2026-04-01
```

Three things vary by platform: the base URL, the authentication, and how the workspace is identified. The Claude API request goes to `api.anthropic.com` with an API key as bearer token. AWS uses `aws-external-anthropic.$AWS_REGION.api.aws`, SigV4 signing and an `anthropic-workspace-id` header. Google Cloud uses `claude.googleapis.com`, a Google access token, and the workspace ID in the URL path. Ingrid can share the two headers and configure the rest per client.